**Q: If every visitor gets a different website, does Netomi think it's even the same brand anymore?**

Justin Wexler, President of Netomi, holds that it is. Describing his vision of the agentic web, in which a site becomes a digital world that responds to each visitor, he said: "Every customer has a unique experience, but they're all interacting with the same brand, grounded in its knowledge, values, and policies." In his account the experience varies from person to person while the brand's knowledge, values, and policies stay common to all. He added that the visitor enters a world that draws on the knowledge and judgment of the entire enterprise.